**Q: What is `server_tool_use` doing inside the `usage` object of my Claude Messages API response? I only expected token counts.**

That nested object reports server tool activity. When the web fetch tool is used, `usage.server_tool_use.web_fetch_requests` gives the number of web fetches for the response. It sits next to `input_tokens`, `output_tokens`, `cache_read_input_tokens` and `cache_creation_input_tokens`:

```json
{
  "usage": {
    "input_tokens": 25039,
    "output_tokens": 931,
    "cache_read_input_tokens": 0,
    "cache_creation_input_tokens": 0,
    "server_tool_use": {
      "web_fetch_requests": 1
    }
  }
}
```

This response involved one fetch. The count doesn't represent an extra fee, since web fetch on the Claude API has no charges beyond standard token costs.